# Migration note: converting a blocking Claude request to a streaming one

A Python script that uses the Anthropic SDK currently waits for the whole reply from Claude Opus 5.6 before it prints anything:

```python
message = anthropic.Anthropic().messages.create(
    model="claude-opus-5-6",
    max_tokens=1024,
    messages=[{"role": "user", "content": "Hello"}],
)
print(message)
```

**The Python change.** Replace `messages.create` with `messages.stream`, open it in a `with` block, and iterate over `text_stream`, which yields the text in pieces:

```python
import anthropic

client = anthropic.Anthropic()

with client.messages.stream(
    max_tokens=1024,
    messages=[{"role": "user", "content": "Hello"}],
    model="claude-opus-5-6",
) as stream:
    for text in stream.text_stream:
        print(text, end="", flush=True)
```

**The command-line change.** A shell script that calls the `ant` CLI keeps its `--model`, `--max-tokens` and `--message` options and gains one flag, `--stream`:

```bash
ant messages create --stream \
  --model claude-opus-5-6 \
  --max-tokens 1024 \
  --message '{role: user, content: "Hello"}'
```

**What changes on the wire.** At the API level, streaming is requested with `"stream": true`, and the Messages API answers incrementally with server-sent events (SSE). Each event has a type name and JSON data. The sequence is `message_start`, then the content blocks, then one or more `message_delta` events, then `message_stop`.

**A trap for code that reads raw events.** The `Message` inside `message_start` resembles the old blocking response, since it has an `id`, a `role`, a `model` and a `usage` value such as `{"input_tokens": 25, "output_tokens": 1}`. It is unfinished, however. Its `content` array is empty, and `stop_reason` and `stop_sequence` are `null`, so logic that inspects the answer or the stop reason cannot run on that first event.